**Q: I heard a brand made $200,000 in one day by following a Triple Whale agent's advice. Is that the story?**

A: Not quite. The $200,000 is the margin over the old record, not the day's total. According to Anthropic's case study on Triple Whale, one customer had its highest revenue day ever and surpassed its previous record by $200,000. It got there by following an agent's exact recommendation to scale specific areas of marketing spend. The agent was one of Triple Whale's Claude-powered agents. The case study does not name the customer or give the total revenue for that day.